A Plugin version whose content scan is still running cannot yet be chosen as the served version in a Claude Enterprise organization that has content scanning enabled. Such a version shows `processing` in `content_scan.status`. Waiting until the scan completes and then sending the same request again is the right response to this refusal. In the Plugins API, the Update Plugin endpoint signals the situation with an HTTP 409 status and the `error_code` value `scan_pending`.